The Hive plugin for Claude lists a range of tools on its marketplace page. Two concern accounts: `accountActivityFeed` and `accountManagementStatus`. Three concern projects: `addProjectBudget`, `addProjectOwner` and `addStatusToProjectView`. The list also includes `addActionActualTime`, `addDashboardTab`, `addFilesToFileLibrary`, `activateSequenceVersion` and `aggregateRecords`, alongside further tools for finance, campaigns, comments and reactions.